**Sending the next request before Claude finishes**

While Claude refactors a module, Elena spots a second function that needs tests. Her habit is to jot the request in a scratch file, wait for the response to end, select the function again, and paste her note.

The Claude Code VS Code extension has message queuing for this. A prompt that is sent while Claude is working becomes a queued message. Elena selects the function in the editor, types "add tests for this function" in the prompt box at the bottom of the chat panel, and presses `Enter`.

The queued message keeps the selection she had when she sent it. She can go on to select other code while she waits, and the queued prompt still carries the function that was highlighted at the moment of sending.